**`RefreshMcpTools` status values**

The `RefreshMcpTools` tool in the TypeScript Agent SDK returns an array with one entry per MCP (Model Context Protocol) server, and each entry has a `status`. `refreshed` means the tool list was re-queried and the new list was applied. `error` means the re-query failed and the previous tool set was kept. `not_connected` means the server has no live connection to query.

```typescript
status: "refreshed" | "error" | "not_connected";
```